**Decision Guide: Deploying Claude for Financial Services**

Anthropic names three main ways to deploy Claude for Financial Services, its package for financial firms. Three questions help a firm sort out its options.

**Who will use it, and in what form?**
- If staff need a finished application, the route is ready-made apps, such as Claude Enterprise and Claude for Microsoft 365.
- If the users are an engineering team, the route is Claude Code, the coding agent that works in the terminal. Updating legacy systems is among its listed uses.
- If the firm wants Claude inside its own trading, risk, KYC (know your customer), or underwriting systems, the route is the API.

**Where will it run, and how will it be bought?**
Claude runs on AWS, Google Cloud, and Azure. Purchasing is possible through AWS Marketplace. One customer account speaks to the cloud question directly. Coinbase said of Anthropic's multi-cloud solution: "It exceeded our performance benchmarks and met all our security requirements, making it the ideal solution." The company added that it thinks Claude will help it build solutions for different customer segments and bring a billion customers to the crypto economy, which is Coinbase's expectation and not a reported result.

**How wide is the rollout?**
Customers receive a dedicated financial services solutions team and tailored onboarding and training from Anthropic. When the rollout is enterprise-wide, consulting partners such as Accenture, Deloitte, KPMG, PwC, and Slalom can support it.